A sales manager in a hurry opens the part breakdown for a new job and looks for machining time or a dollar figure he can read out over the phone. He finds neither, and asks whether a column could be added.

In the claude-for-manufacturing plugin, the geometry estimate carries no hours, no rates and no prices, and the omission is deliberate. The estimate describes the part as the plant would make it. The `quote-build` skill derives hours from it only after Gate 3 of the RFQ-to-quote chain.

The contract gives its reason directly: hours derived from a model nobody has confirmed are "a guess with a decimal point". A geometry estimate that grew an hours column would let an unconfirmed model price a job. The manager's hours therefore come from `quote-build`, after Gate 3, and never from the estimate itself.